A contractor's export of hourly Claude token usage stops partway through the month, and when he resumed it the next morning the request failed with HTTP 410. His script calls the Claude API's legacy report `GET /v1/organizations/analytics/usage_report`, available to Claude Enterprise organizations with a `read:analytics` API key.

The export stopped early because the response is paginated. When it contains `"has_more": true`, the script must take the opaque cursor in `next_page` and send it as the `page` parameter, keeping the other parameters unchanged. It repeats this until `has_more` is false and `next_page` is null.

The 410 means that the cursor expired, which can happen after the underlying data refreshes, typically every 4 hours. Pagination must then restart from the first page. New integrations should use `GET /v1/organizations/analytics/usage` instead.